**`client.beta.sessions.events.stream` in the Anthropic Python SDK**

`client.beta.sessions.events.stream(session_id=session.id)` opens a server-sent events (SSE) stream for one Claude Managed Agents session. The method sits in the SDK's `beta` namespace. It works as a context manager, and the object it yields is iterable, producing one event at a time. Client code picks its handling by checking `event.type`.

```python
with client.beta.sessions.events.stream(session_id=session.id) as stream:
    for event in stream:
        if event.type == "agent.message":
            ...
        elif event.type == "session.status_terminated":
            break
```